**Q: I'd like my MCP server to require different permissions for different tools. Is anyone in the MCP community working out how per-tool scopes should look?**

That question sits with the Authorization Interest Group of the Model Context Protocol (MCP), under scope and permission granularity. The group discusses whether and how MCP servers should advertise fine-grained scopes, either per tool or per resource, and how clients should request those scopes and present them. Note the word "whether": advertising such scopes at all is part of the discussion. The group also looks at granularity beyond scope strings, including Rich Authorization Requests, structured denials, and remediation hints. Your use case can go in a thread in the `#auth-ig` Discord channel.